Should Claude look up functions by pattern or by plain phrases? The developer of an online auction site's seller assistant, running on `claude-opus-5-6` with 300 functions, has to decide.

Claude Platform's tool search tool, which lets Claude find and load tools on demand, comes in two variants. With Regex, Claude constructs regex patterns to search for tools. They are Python `re.search()` patterns, matched case-insensitively, of at most 200 characters:

```json
{"type": "tool_search_tool_regex_20251119", "name": "tool_search_tool_regex"}
```

With BM25, Claude searches with natural language queries of at most 500 characters:

```json
{"type": "tool_search_tool_bm25_20251119", "name": "tool_search_tool_bm25"}
```

In either case Claude writes the query itself. The developer selects a variant by placing its entry in the `tools` array of the Claude API request, next to the auction functions marked `defer_loading: true`. Both variants are available on Claude 4.5 and later models.